# Runbook: live tests for the three session-store adapters

The Claude Agent SDK for TypeScript keeps three reference `SessionStore` adapters in `examples/session-stores/`: `S3SessionStore` (`s3/src/S3SessionStore.ts`), `RedisSessionStore` (`redis/src/RedisSessionStore.ts`) and `PostgresSessionStore` (`postgres/src/PostgresSessionStore.ts`). Each one plugs into `query()` through `options: { sessionStore: store }`. They are meant to be copied, they are absent from npm, and they are not maintained as production code. Live tests exercise an adapter against a real backend and are switched on by environment variables. For every adapter, run `npm install` and then `npm run test:live` inside its directory.

**S3** (`examples/session-stores/s3`). Start a local MinIO server with `docker run -d -p 9000:9000 minio/minio server /data` and create a bucket through the `minio/mc` image. Four variables are set for the run: `SESSION_STORE_S3_ENDPOINT` (for example `http://localhost:9000`), `SESSION_STORE_S3_BUCKET`, `SESSION_STORE_S3_ACCESS_KEY` and `SESSION_STORE_S3_SECRET_KEY`.

**Redis** (`examples/session-stores/redis`). One container and one variable are enough:

```bash
docker run -d -p 6379:6379 redis:7-alpine
SESSION_STORE_REDIS_URL=redis://localhost:6379/0 npm run test:live
```

**Postgres** (`examples/session-stores/postgres`). Here the conformance tests exist only in live form, since nothing in-process mocks Postgres the way `ioredis-mock` mocks Redis. If `SESSION_STORE_POSTGRES_URL` is unset, they skip on their own.

```bash
docker run -d -p 5432:5432 -e POSTGRES_PASSWORD=postgres postgres:16-alpine
SESSION_STORE_POSTGRES_URL=postgresql://postgres:postgres@localhost:5432/postgres \
  npm run test:live
```

A Postgres run works in a random-suffixed table that it creates and then `DROP`s at teardown.

Passing these tests shows correctness and says nothing about resilience, so load-test an adapter at your expected throughput before production use.